**Handing a whole toolkit to a new hire**

Each time someone joins Diego's data team, he sends a zip file and a page of instructions for copying the team's Claude Code customizations into place. Something always gets missed.

A Claude Code plugin replaces the zip file. A plugin is a bundle of skills, hooks, subagents, and MCP servers packaged as a single installable unit. Skills hold instructions or workflows, hooks run automatically at lifecycle points, subagents handle delegated tasks, and MCP servers supply external tools. The new hire installs one thing.

Diego also wonders about clashes, since another team's plugin has a skill named `review` just as his does. Plugin skills are namespaced as `plugin-name:skill-name` so that multiple plugins can coexist. If his plugin is called `data-tools`, his skill is `data-tools:review`, and the other one carries its own plugin's name.